**Q: A handful of parameters with a few values each can't add up to many variants, right? Listing the ranges seems like enough.**

That belief is mistaken, and the design-space-explore skill in Anthropic's Claude for Manufacturing plugin is written around the mistake. Variant counts multiply: five parameters at five values each gives 3,125 combinations. A plan that sounds reasonable when described in words can turn into an unreasonable number of CAD variants once it is multiplied out. For that reason the skill tells Claude always to compute the actual count and show it before generating. The engineer is the one deciding whether the run is worth doing, and the skill's position is that this decision needs the number rather than the description.